Before running her new grant-report skill even once, Hannah, who works at a small nonprofit, spent an afternoon trying to list every pass/fail check the output should meet. She kept guessing at what the report would look like and rewriting the list.

In Agent Skills evaluations, those checks are called assertions: verifiable statements about what the output should contain or achieve. The order matters. Assertions are added after the first round of outputs, because you often don't know what "good" looks like until the skill has run.

So Hannah starts with 2-3 test cases in `evals/evals.json`, each with only a realistic prompt, a human-readable expected output and any input files. She runs them, reads what the agent produced, and then writes assertions such as "The report includes at least 3 recommendations", based on real outputs.